`client.files.retrieveMetadata` returns the metadata of one file in the Claude Files API. It takes the file ID, and the awaited result includes `filename` and `size_bytes`, the size in bytes. The method belongs to the Anthropic TypeScript SDK, where version 0.119.0 or later calls it without any beta header.

```typescript
const meta = await client.files.retrieveMetadata("file_011CNha8iCJcU1wXNR6q4V8w");
console.log(meta.filename, meta.size_bytes);
```